**Is there a flag to force fresh posture results?**

*Many APIs offer a refresh option. What's the equivalent for Security posture in the Compliance API?*

None exists, and none is needed: the endpoint evaluates every control at the moment you call it. It also takes no query parameters, so adding one returns 400. The plain request is already the fresh one:

```bash
curl --fail-with-body -sS \
  "https://api.anthropic.com/v1/compliance/organizations/91012d09-e48b-438e-a489-1bebfd8fa6f9/security_posture" \
  -H "x-api-key: $ANTHROPIC_COMPLIANCE_ACCESS_KEY" \
  -H "anthropic-version: 2026-10-21"
```

Fresh evaluation has one limit: a change made in the last few minutes might not show in the result. If a very recent edit is missing, call again later before concluding that it failed.